**Claude Code is using a lot of memory. What do I send with my report?**

*My session's memory use is huge. I'd like to file an issue with some evidence. Should I just attach whatever dump files I can get?*

No, attach only one of them. Run `/heapdump` in Claude Code (its full form is `/heapdump [--with-text]`), the command for diagnosing high memory usage. It writes a JavaScript heap snapshot and a memory breakdown to `~/Desktop`, or to your home directory if that folder doesn't exist.

The file that belongs in a memory issue report is the `-diagnostics.json` one. Don't share the `.heapsnapshot` file, because it can contain your full conversation and your credentials.